**Checking whether Claude Meetings notes went out**

After a meeting, the Claude Meetings assistant's notes may be distributed, and the distribution may also not happen. Both cases show up in the Claude API's compliance activity feed, `GET /v1/compliance/activities`, under a single activity type. Telling them apart means reading the `outcome` field, which is `sent`, `failed`, `not_sent` or `unspecified`. The activity that covers both successful and unsuccessful distribution has the type string `meeting_notes_distributed`, and it appears in the response's `data` array as a `MeetingNotesDistributed` object.